Build commands that differ across every subdirectory, and legacy code spread over folders with no shared root, are difficulties that small, simple codebases rarely present. Anthropic cited both in May 2026 as challenges of the environments where its coding tool was already in production use: multi-million-line monorepos, legacy systems decades old, architectures distributed over dozens of repositories, and companies employing thousands of developers. The tool was Claude Code, and the report appeared in the article "How Claude Code works in large codebases: Best practices and where to start."